`max_tokens`, a call cap and a task timeout are all stops on a Claude API task: limits enforced from outside the model. When a stop sits above what healthy tasks need, which is where it belongs, it rarely moves p50 or p90 latency, the median and 90th-percentile task times. Its value is judged on the worst case instead.